A developer at a travel publisher, Lars, watches his Claude research agent fill its context with full web pages partway through a hard question. His workaround is to cap the agent at a few page reads, which leaves the research unfinished.

Programmatic tool calling on the Messages API fits this problem. It lets Claude call `web_search` and `web_fetch` from Python code running in the `code_execution` sandbox. The Claude Cookbook agentic search notebook of June 25, 2026, which tests `claude-sonnet-5-5`, calls it the single biggest efficiency lever for deep research.

One question can issue 50+ fetches. Without programmatic tool calling, every one of those page bodies lands in context. With it, Claude reads the pages in the sandbox and surfaces only what it needs. Lars enables it by making search and fetch callable from code execution, with their results excluded from the response.